"We set ninety days, so why does your report still show Cowork conversations from last spring?" The question comes from an opera house administrator, who had shortened how long artifacts are kept.

The report reads local sessions, the conversations run on users' machines, through the Compliance API for Claude Enterprise. A retention period set for artifacts or for projects has no effect on those sessions. Only a finite custom period set for chats or for all data applies to them. Without one, captured content is stored for the default 6 years from capture (30 days in organizations with HIPAA readiness enabled).

To change what the report covers, the administrator opens claude.ai, goes to **Organization settings**, opens the **Data and privacy** page, and sets the period for chats or for all data. The setting that counts is the one in the organization that ran the session.